**Merge policy for preserved-thinking fixes**

This policy covers changes made so that Claude's earlier reasoning stays valid on models with preserved thinking, such as Claude Fable 5.2. On those models, editing the system prompt, tools or earlier messages invalidates the `thinking` blocks that follow.

**Lane A: merge on review.** Most fixes belong here. They alter the way history travels from one request to the next, for example by storing turns exactly as sent, and leave the content the model receives unchanged. Such fixes preserve behavior by construction.

**Lane B: merge after the eval.** Three kinds of change can shift the model's output and require the project's eval, test suite or outcome checks:

- swapping in a different compaction scheme;
- deciding to drop thinking at some boundary;
- changing what Claude is told or trusts.

The third kind is easy to misfile. Relocating a file out of the `system` prompt looks like plumbing, and so does sending reminders less often, but both alter what Claude is told or trusts. Both go in Lane B.

**Safety exception.** A safety fix ships without waiting for the eval, even when it would otherwise fall in Lane B.

**What Lane B compares against.** Before the first fix merges, record the eval score for the current harness if one exists, alongside the share of conversations that break and the turn of each first break. Check the runs behind that score. If any of them received a 400 from the preserved-thinking check, the score is not a clean baseline, and the report must say so.